`client.organization.users` groups the Python SDK's Claude Admin API methods for organization members. `list` returns members with their `id`, `email` and `role`. `update` takes a `user_...` ID and sets the organization role. `remove` takes the same kind of ID, removes the member and returns an object with the `id`. In a Claude Console organization, send `update` and `remove` with an access token in `ANTHROPIC_AUTH_TOKEN` and with `ANTHROPIC_API_KEY` unset. Claude Enterprise organizations use the User management samples.

```python
client = anthropic.Anthropic()

users = client.organization.users.list(limit=10)
user = client.organization.users.update(
    "user_01WxYzAbCdEfGhJkMnPqRsTu", role="developer"
)
removed_user = client.organization.users.remove("user_01WxYzAbCdEfGhJkMnPqRsTu")
```